A food-truck ordering platform moving to `claude-opus-5-6` finds three old requests that each begin Claude's reply by hand. One opens a curly brace for menu data, one starts a kitchen-ticket layout, and one exists to skip "Sure, here you go."

Each is a prefill, an `assistant` message placed last in `messages`, and `claude-opus-5-6` answers that with a 400 error. The first step in the Claude Messages API is the same for all three: end `messages` with a `user` message. The rest depends on the goal.

- **Menu data as JSON:** structured outputs make the response follow a schema.
- **Kitchen-ticket layout:** any other output format is described in the system prompt, the request's `system` field.
- **No preamble:** the system prompt asks for a direct answer.

A system prompt instruction doesn't guarantee how the response starts, so the app checks the ticket and direct-answer text in code.